Suppose an agent built on the Claude Messages API has been exchanging tool calls and results for hours, and its input keeps growing. The application can name a number of input tokens in its regular requests and let the API condense the earlier history mid-request as soon as that number is hit. This behavior, where summarization happens inside a normal request and is triggered by size, is called threshold compaction, or compaction at a token threshold. It is a beta feature and is the automatic variety of compaction on Claude Platform.